Two customers want the same construction-bid drafting tool, one hosted on AWS and the other on Google Cloud. Its vendor built the prototype on the Claude API, with bid text appearing as the agent writes, and considered faking that effect elsewhere by dripping out finished replies on a timer.

The fake isn't needed. Event deltas, the Claude Managed Agents feature that previews reply text during generation, are available in beta for all models on four platforms:

- Claude API
- Amazon Bedrock
- Claude Platform on AWS
- Claude Models on Google Cloud (Anthropic managed)

The status is beta on each of them, and the required beta header is `managed-agents-2026-04-01`. To get previews, the tool adds the `event_deltas[]` query parameter with `agent.message` to each stream connection it reads. The previews are best effort, so the saved bid should come from the buffered `agent.message` event.